**Our agent reads test logs in the background and can also push a deploy. Do those two tools need different care?**

Each raises a separate concern in a Messages API loop for Claude's async tools, which run slow work in the background and deliver results later.

The log reader's concern is content. Real output such as a test log can carry text from outside your control, so treat it as untrusted, following Anthropic's async tools guidance titled "Treat tool output as untrusted".

The deploy tool's concern is the action. A deploy, like a payment, is a risky step, and a tool that takes one calls for the guidance titled "Handle async tool output safely". The stand-in tool in Anthropic's async loop tutorial only sleeps and returns a fixed summary.